Claude Sonnet 5 and its successors differ in how an operator can add instructions once a Claude API conversation is under way. On Claude Sonnet 5 the top-level `system` field is used. Claude Sonnet 5.5 and Claude Sonnet 5.6 accept a `role: "system"` entry inside `messages[]`, as do Claude Haiku 5.5, Claude Opus 5.6, Claude Opus 5.5, Claude Opus 5, Claude Opus 4.8, Claude Fable 5.2, Claude Fable 5.1, Claude Fable 5, Claude Mythos 5.2, Claude Mythos 5.1 and Claude Mythos 5. This feature, the mid-conversation system message, is not a beta and needs no header, though availability also depends on the platform.